`~~source control` names the Source control category among the connectors of the Engineering plugin in anthropics/knowledge-work-plugins. It is a placeholder that stands for the version control tool the user connects. GitHub is the MCP server included with the plugin for this category. Two more products, GitLab and Bitbucket, are listed in the plugin's CONNECTORS.md under "Other options", separate from the included server.